**Q: We've run agents in production for a while. How do leading firms decide whether to move to a newly released model, and what if it does worse?**

Anthropic's guide "The AI investment firm" describes a test-first process. When a new model is released, firms run the same evals, the scored tests built from the team's real work, and compare the new model's work with the current model's. If the scores hold, they upgrade. If the scores drop, they adjust the instructions and skills (the written methods that Claude follows) and test again until the new model meets or exceeds the performance of its predecessor.